**Which Claude Tag action also deletes the installation credential**

Two actions delete the same set of a Slack workspace's Claude data, but only one also deletes the Claude Tag app's installation credential. Disconnecting the workspace leaves the app installed; the action that takes the credential too is uninstalling the app. Enterprise Grid has an exception. Claude may still be active in a workspace after its individually installed app was removed, with no certainty that the data was deleted. That happens when the Grid is connected to Claude and the workspace is also covered by an org-wide installation.